**Can I keep my accumulated preview as the final message?**

*By the time `agent.message` shows up on my Claude Managed Agents stream, I've already collected all the deltas in Python. Can't I just ignore it?*

No. Previews in the Managed Agents beta are best effort, and under load the server might shed deltas, leaving you only a prefix of the text. The buffered `agent.message` is the record, and it replaces and closes the preview. With `previews` as your dict of snapshots keyed by event ID, handle it in your `match event.type` block:

```python
case "agent.message":
    preview = accumulate_managed_agents_event(
        previews.pop(event.id, None), event
    )
    text = "".join(block.text for block in preview.content)
```

The `pop` removes the open entry, and the SDK helper swaps in the buffered content for you to render.